**The `experiencer` axis in clinical-note-extract's FHIR export**

`experiencer` is one of three assertion axes that the clinical-note-extract skill (anthropics/healthcare) records for a finding in a clinical note. It says whom the finding concerns: `patient`, `family_member` or `other`. In the skill's optional FHIR export, any finding that is not about the patient goes to `FamilyMemberHistory.condition` and is not written as a `Condition` resource:

```
experiencer != patient  →  FamilyMemberHistory.condition  (not Condition)
```